**Q: How does Anthropic's prior-auth skill find the coverage policy that applies to a requested service?**

Policy lookup in the anthropics/healthcare Prior Authorization Review Skill goes through the CMS Coverage MCP Connector. It offers `cms_search_all(...)` and `cms_lcd_details(...)`, used to find applicable LCDs/NCDs (the Medicare coverage policies the skill draws on), retrieve detailed coverage criteria and check covered codes. In the intake step, the search uses the service description and the member's state, with a limit of 10 results:

```python
cms_search_all(
    search_term="[service description]",
    state="[member_state]",
    max_results=10
)
```

When the call succeeds, the skill displays the policy ID and title that it found.